**Q: Why would prompt caching matter so much for Hebbia, and how big is the gain?**

The reason is how repetitive Hebbia's requests are. Prompt caching is a Claude capability that speeds up responses when input is repeated from one request to the next. Product Manager Divya Mehta explained that in Hebbia's document processing, "the prompt is a handful of tokens, but the document is exactly the same every single time." Hebbia's Claude customer case study puts numbers on this: with 95% of tokens repeated across document analysis, prompt caching can reduce response times by up to 85%. The 85% figure is an upper bound, and it is stated for that level of token repetition.